**Custom `fetch` and middleware together in TypeScript: pick one?**

*A colleague says that once we give the Anthropic TypeScript SDK our own `fetch`, we take over the whole pipeline and `middleware: [first, second]` stops firing. Is that so?*

Your colleague is mistaken. In the Anthropic SDK, a custom HTTP client does not bypass middleware. The HTTP client is the last stop on the outbound path: a request arrives there only after every middleware has run its "before" code, meaning whatever precedes the `next(request)` call. Your `fetch` therefore receives the request as the middleware chain left it, including any replacement made along the way. The response then travels back through `second` and `first`. The same holds for `http_client` in Python or `option.WithHTTPClient()` in Go.